**Reference card: EFS bucket permissions grouped by action**

This card covers four of the seven IAM roles through which Anthropic accesses an Amazon S3 bucket in customer-owned storage for Enterprise Frontier Safeguards (EFS, in beta), together with `read`, the counterpart of `ingest`. It leaves out `maintenance` and `media-erasure`. Start from the action you care about.

**Writing**
- `ingest` puts Sealed Safety Data under `slab/` and `media/`.
- `verify` puts test objects under `verify/`.
- `transcripts` puts Transcripts under `transcripts/`.
- `review` puts Safety Cases under `review-cases/`, summaries under `review-summaries/` and Safety Notices under `review-notices/`.

**Reading**
- `read` reads under `slab/`, `media/` and `slab-manifest/`.
- `verify` reads its test objects and their versions, the bucket's configuration, and the inventory report manifests under `inventory/`.
- `review` reads Safety Cases and your team's responses under `review-responses/`.

**Listing**
- `read` lists the three prefixes that it reads.
- `verify` lists `inventory/` and the object versions under `verify/`.
- `transcripts` lists Transcript versions.
- `review` lists Safety Cases and your team's responses.

**Deleting**
- `verify` deletes test objects and their versions.
- `transcripts` permanently deletes Transcript versions.
- `review` permanently deletes cases, summaries and Safety Notices.

**Ruled out**
- Reading a Transcript is impossible for both `transcripts` and `review`.
- Writing, changing or deleting a response under `review-responses/` is impossible for `review`.

Each role's full policy is in the setup file that the Claude Console's **Connect storage** dialog provides.